**The kotlin-lsp Plugin for Claude Code**

Anthropic keeps its own plugins for Claude in the GitHub repository anthropics/claude-plugins-official, which also holds the `claude-plugins-official` marketplace for Claude Code. The repository has two plugin folders. `/plugins` contains internal plugins developed and maintained by Anthropic, while `/external_plugins` holds older third-party plugins along with Anthropic's channel plugins. The kotlin-lsp plugin lives in the first folder, at `plugins/kotlin-lsp`.

Its README describes it in one sentence: "Kotlin language server for Claude Code, providing code intelligence, refactoring, and analysis." A language server is a program that answers questions about source code in one programming language, and this plugin makes such a program available to Claude Code for Kotlin.

Four capabilities are named specifically. In Kotlin files, Claude Code can use go-to-definition, which locates where a name is defined; find references, which lists where a name is used; hover information, which gives details about a name; and diagnostics, which report problems in the code.

Those capabilities depend on two conditions that must both hold. The plugin has to be enabled, and the `kotlin-lsp` executable has to be on the user's `PATH`, the list of directories searched for commands. The same name, kotlin-lsp, therefore refers to two things: the Claude Code plugin and the command-line program that it relies on.

The plugin's scope is set by file extension. It supports `.kt` and `.kts`, and these two are the only extensions its README lists.